**My computer use loop takes one tool call per turn and switches on `input.action`. What must change for `computer_toolset_20260801` on Claude Opus 5.6?**

Three parts of the loop need work. First, iterate over all the `tool_use` blocks in a turn, because Claude Opus 5.6 can issue several actions together and a loop that handles only one would miss the rest. Second, stop reading `input.action`, since the action is now given by each block's `name` (`Name` in the C# and Go SDKs). Third, copy each block's `toolset_name` onto the result that answers it. That field is spelled `toolsetName` in Java and PHP, and `ToolsetName` in C# and Go.